**Matching Cowork events to accounts in Anthropic admin APIs**

Anthropic admin APIs identify accounts with a tagged ID such as `user_01BWBeN28...`. To find an ID in that same format on a Cowork OpenTelemetry event, read the `user.account_id` attribute. This works when Cowork runs as a first-party deployment. A third-party deployment omits the field, along with the other account attributes. Cowork's OpenTelemetry monitoring is a feature of the Team and Enterprise plans.